**Searched our SDK for `eager_input_streaming` and found nothing. Unsupported?**

*Mixed shop: C#, PHP, Java, a bit of Ruby.*

Try other spellings. The Go, Java, Ruby, C# and PHP Claude SDKs expose eager input streaming (unbuffered, unvalidated tool-input fragments on streamed requests) as a field on the tool param type. Depending on the language it appears as `EagerInputStreaming`, `.eagerInputStreaming(true)`, `'eagerInputStreaming' => true` or `eager_input_streaming:`.

A Ruby `BaseTool` subclass sets it this way:

```ruby
tool_options eager_input_streaming: true
```

Before enabling it, add validation inside `run` for Java annotated classes, Go struct tags, Ruby `BaseTool` and PHP `BetaRunnableTool`. The first three let a missing required field through, and the PHP helper passes along whatever was parsed.